A newsletter writer covering artificial intelligence startups asks for a funding roundup without naming any firms, then wonders which companies the search will begin from. In the S&P Global plugin's funding-digest skill, published in the anthropics/financial-services repository, the answer is in the sector seed reference, `sector-seeds.md`. Seeds are the starter companies used when a user gives a sector but no specific companies.

The AI / Machine Learning seeds, listed under Technology / Software, are OpenAI, Anthropic, Databricks, Scale AI, Cohere, Hugging Face, Mistral AI, xAI, Perplexity AI, Runway ML, Together AI, Character.ai, Groq, Stability AI, Aleph Alpha and Magic AI. These sixteen names are where the search begins rather than where it ends, since the reference has Claude expand them with `get_competitors_from_identifiers` and validate them with `get_info_from_identifiers`.